Dynamic filtering cuts the token cost of web fetch on Claude Platform by placing a step between retrieval and context: Claude writes code, runs it on the fetched webpage or PDF, and loads only what the code keeps. It suits pulling particular sections out of long documents, processing structured data found on webpages, and picking relevant information out of PDFs. Use tool version `web_fetch_20260209` or a later one with Claude 4.6 and later models or Claude Mythos Preview. It is not offered on Microsoft Foundry deployments hosted on Azure.